**What does an empty `revoked_connection_ids` prove?**

Linked billing lets an app bill Claude API requests to a customer's own Claude organization. It belongs to Claude Platform OAuth, a Beta Service that can change and might not suit production use. A *connection* is the record that ties the customer's organization to the user profile you created for them.

The Claude API unlink endpoint ends your app's connections on a profile:

```bash
curl https://api.anthropic.com/v1/user_profiles/uprof_01HV9Z/unlink \
  -H "authorization: Bearer $ANTHROPIC_AUTH_TOKEN" \
  -H "anthropic-version: 2026-10-21" \
  -H "anthropic-beta: user-profiles-search-2026-08-30" \
  -H "content-type: application/json" \
  -d '{"oauth_app_id": "clid_01ABcDeFgHiJkLmNoPqRsTuV"}'
```

The URL names the profile, and `oauth_app_id` in the body carries your app's client ID. `ANTHROPIC_AUTH_TOKEN` is the access token of your operator service account, so the call needs no client authentication. It does need the beta header.

The reply contains `revoked_connection_ids`. What an empty list means depends on the history of the call.

**No earlier failure.** The profile had no active connection, so there was nothing to end.

**An earlier attempt returned `503` more than a day ago.** Here the empty list proves little. A `503` means that only some connections might have ended. A repeat this late can answer `200` with an empty list while revoking nothing that remains of the connections the failed request ended. Those connections can keep OAuth tokens or billing access.

A dependable fix after a `503` is a revocation request to `auth.claude.com` for each `connection_id` you had stored before the failure. It works however much time has passed, and it leaves alone any connection the customer has made since. Retrying the unlink endpoint with backoff also works within a day of the first request, but it ends such a newer connection too.